The head of engineering at an appointment-reminder service has fifteen minutes between meetings and plans to spend them agreeing to Anthropic's safeguards terms. The service writes messages for salons, garages and some physiotherapy practices, whose requests include patient details.

Accepting the terms for Enterprise Frontier Safeguards (EFS) on Claude Platform calls for preparation first. The company should review two topics: what getting access to EFS changes, and what can block EFS for its internal organization, the one that holds its own use of Claude.

The physiotherapy requests add a third task. When customers' traffic includes protected health information (PHI), the company first plans how to split that traffic off, since an organization that processes PHI doesn't get EFS. Only after that does the Organization Admin accept the terms in the Verification Portal.